Hiroshi works on survey data, and his Python script stops whenever Claude Code sends back an unusually large tool result. The traceback mentions JSON, so he spent an hour hunting for malformed data.

The exception was `CLIJSONDecodeError`, and in the Python Agent SDK it has two causes. It is raised when JSON parsing fails, and also when one message from the CLI is longer than `max_buffer_size`. An oversized message therefore produces the same exception as broken JSON, and raising that limit addresses the size case. The class subclasses `ClaudeSDKError` and exposes `line`, the line that failed to parse, and `original_error`, the original JSON decode exception.

```python
async def main():
    try:
        async for message in query(prompt="Load and describe the survey export"):
            print(message)
    except CLIJSONDecodeError as e:
        print(len(e.line), e.original_error)
```